A construction firm's monthly Claude cost sheet lists spend per site code. One line shows no site that anyone recognizes, only text beginning with `anthropic:unknown`. The developer considers emailing all staff to ask whose spend it is.

The sheet draws on `tags.claude_apps`, the chat and session tag dimension of the Usage and Cost Analytics API (beta, header `analytics-usage-cost-2026-08-24`). A value with this prefix appears when a member's Claude app sends something that doesn't match any of the values defined for the tag.

A second request identifies the people involved. The developer filters by the text exactly as the row displays it, then replaces the tag grouping with `actor`. The resulting rows show who to contact for the correct site code, so a company-wide email is unnecessary.